A partial model name is enough when an MCP server suggests a model for `sampling/createMessage`. Writing `claude` should cover every Claude model, `sonnet` should cover names such as `claude-3-sonnet-20240229` and `claude-3-5-sonnet-20241022`, and the longer `claude-3-5-sonnet` should match `claude-3-5-sonnet-20241022`. This works because clients SHOULD apply substring matching to the `name` field of `ModelHint`, a type that Model Context Protocol version 2026-07-28 retains with a deprecation notice.